**Two hook questions about the Claude Code self-hosted runner: do `spawn-runner` hooks run one at a time, and can a checkout hook abort a session outright?**

Both behaviors changed in Claude Code 2.1.330. A `spawn-runner` hook can now start while earlier ones are still running. The number running together is capped per orchestrator by `--hook-concurrency`, which defaults to 4. If your hook can't run beside another, set the option to 1:

```
--hook-concurrency 1
```

For the second question, have the checkout hook exit with status 108. When a self-hosted runner sees that status, it stops the session's start at once and no other runners are tried.